Assuming that the first content block of a tool-calling response is the call itself would fail on Anthropic's Claude Messages API weather example. Its requests to `claude-opus-5-6` set just four fields (`model`, `max_tokens`, `tools`, `messages`), yet the first response places another block ahead of the `tool_use` block that names the tool. That leading block is a `thinking` block with empty text:

```json
{ "type": "thinking", "thinking": "", "signature": "EosnCkYICxIMMb3L" }
```